**Decision guide: can this Claude model take `budget_tokens`?**

A Claude API request uses extended thinking when it sets `thinking.type` to `"enabled"` and gives a fixed thinking budget in `budget_tokens`. The setting is deprecated and meant for earlier models. Its replacement is adaptive thinking, selected with `"adaptive"`, whose depth comes from `output_config.effort`. The model you call decides which options you have.

| Model | Request with `"enabled"` | What to do |
| --- | --- | --- |
| Claude Haiku 4.5 | Works; the only thinking mode | Keep `budget_tokens` |
| Claude Opus 4.5 (a deprecated model) | Works; the only thinking mode | Keep `budget_tokens` until you change models |
| Claude Opus 4.6, Claude Sonnet 4.6 | Works, but deprecated | Migrate; a budget remains possible as a fallback |
| Claude 4.7 and later | 400 error | Use adaptive thinking |

**Staying on Claude Haiku 4.5 or Claude Opus 4.5.** Adaptive thinking isn't available on either model, so a budget is the right choice. Drop it only when you move to a model that has adaptive thinking.

**Running Claude Opus 4.6 or Claude Sonnet 4.6.** Both modes are accepted. That overlap is why a team that has already adopted adaptive thinking on these two models can return to a fixed budget. The team would be returning to a deprecated setting, though.

**Upgrading to Claude 4.7 or later, for example Claude Opus 5.6.** The move to adaptive thinking is one-way on these models. Because `"enabled"` is rejected, restoring `budget_tokens` can't be part of a recovery plan while you keep calling them.